**Zomato in the Claude marketplace**

Zomato has an entry in the Claude marketplace, at claude.com/marketplace/plugins/zomato, where it is described as a "Fast & easy online food ordering and delivery service." The entry presents the Zomato MCP server, the integration that connects the Zomato service to Claude. According to the listing, this server brings India's largest food ordering experience directly into Claude. The page offers an "Add to Claude" link.